# Capacity notes: streaming from three self-hosted Claude Managed Agents servers

Consider three self-hosted Claude Managed Agents servers that share one PostgreSQL database (`store.backend: postgres`) while their clients stream session events. Four settings shape the load, and the three `store.*` ones apply only to that backend.

**Database pools.** `store.pool_max_conns` (`CMA_STORE__POOL_MAX_CONNS`) is a ceiling for the pool of each individual server. At the default of `24`, three pools can open up to 72 connections in total. At the minimum of `4`, they can open 12.

**Event freshness.** Each server repeatedly asks the database for the newest events in the sessions that its own clients are streaming. `store.event_poll_interval` (`CMA_STORE__EVENT_POLL_INTERVAL`) spaces those requests, `25ms` apart by default. When the first server records an event and the client is attached to the second, the event waits no more than about one interval.

**The notification listener.** A server listens for notifications on one connection, configured by `store.listen_database_url` (`CMA_STORE__LISTEN_DATABASE_URL`). Left unset, it reuses `store.database_url`. A connection pooler in transaction mode can't carry it. The same default and the same restriction hold for `store.migrate_database_url` (`CMA_STORE__MIGRATE_DATABASE_URL`), which the `migrate` command uses.

**Client connections.** `server.max_connections` (`CMA_SERVER__MAX_CONNECTIONS`) concerns connections on `server.addr` rather than database connections. Its default of `0` leaves them unlimited. Any cap must leave room for event streams, worker polls, and health probes together. At the cap, a new connection is held until another closes or its client gives up, and on Kubernetes the kubelet restarts a pod whose probes are held too long.

```yaml
server:
  max_connections: 0
store:
  backend: postgres
  pool_max_conns: 24
  event_poll_interval: 25ms
```